**Q: I clone a lot of other people's repos. If I've turned off the server-side check for auto mode in Claude Code on my machine, could a repo's settings or some plugin quietly flip it on again?**

On Claude Code 2.1.319 or later, no. The November 6, 2026 release changed auto mode so that a project's settings files can no longer switch its server-side check back on once you have switched it off outside the project. The same restriction covers plugins.

Note the condition: the protection applies when you made the choice outside the project, so that is where to turn the check off. If you aren't sure your installation includes this change, run `claude --version` and look for 2.1.319 or newer.